**Q: So the privilege log tool in Claude for Legal only makes the easy calls and flags things for a lawyer? That's how I understood it.**

You understood it correctly. The Privilege Log Reviewer does a first-pass privilege log review: it makes the obvious calls and raises flags for attorney review. It is an agent in the `litigation-legal` plugin of Anthropic's Claude for Legal, run with:

```
/litigation-legal:privilege-log-review
```

Anthropic says the plugins are built with conservative defaults on privilege and subjective legal calls. The obvious calls are also part of a draft, since every Claude for Legal output is for attorney review and is not a legal conclusion.